**Q: Our team likes to keep configuration in git. Can we define Claude Managed Agents resources as files and sync them?**

A: Use `ant apply`, which is part of the `ant` CLI from version 1.30.0 onward:

```bash
ant apply
```

The command creates and updates five kinds of Claude Managed Agents resources from files in a repository: agents, environments, skills, memory stores and deployments. As it does so, it records their IDs in a lockfile named `claude-lock.json`, and the developer commits that lockfile to the repository. If the CLI isn't installed yet, `brew install anthropics/tap/ant`, a release binary or `go install` will provide it.